Sun-hee removed the approval handler from her marketing-automation agent after turning prompts off, assuming it would never be needed again. A teammate asks which calls might still want an answer.

In the Claude Agent SDK's `bypassPermissions` mode, several kinds of call still fall through to `canUseTool`, the callback that handles calls needing approval:

* claude.ai connector tools that her organization set to `ask`
* Tools that require user interaction, such as `AskUserQuestion`
* Recognized critical-path removals, such as `rm -rf ~`
* Bash commands flagged `Dangerous rm operation not ruled out`
* Outside a cloud session, custom tools that her application marks `always_ask`

Sun-hee restores the callback so her application can answer these calls. The check for critical-path removals can miss some commands, and under the sandbox's auto-allow mode some such removals in inline scripts run without reaching the callback.